The network team's Slack channel fills with bot messages all day: the same warning repeated, bursts of near-identical ones, and one that keeps switching on and off. Their lead, Tomás, can no longer spot what matters. In the claude-tag-oncall plugin, `incident-investigate` serves as the standing sorting layer for a team's alert feed, using a signal-vs-noise ladder. Repeats, twins and storms are folded into one thread. Flapping and stale alerts are flagged once, but Claude never acks or clears them. Chatter is silenced. The skill also drafts fixes for bad alert rules, for a person and where team policy allows. Tomás can add an optional scheduled review of alerts nobody replied to, so that unanswered ones get a second look.